Support engineers at a photo-printing service still meet the retired address of their messaging backend in old tickets. The developer wants Claude to have that history, yet when she pasted it among the working instructions it crowded out the steps that matter today.

An "Old patterns" section suits this need. In an Agent Skill, whose `SKILL.md` file holds the instructions that Claude reads, deprecated approaches go there, below the current method. Anthropic's example uses a placeholder host and a `<details>` block:

```markdown
## Old patterns

<details>
<summary>Legacy v1 API (deprecated 2025-08)</summary>

The v1 API used: `api.example.com/v1/messages`

This endpoint is no longer supported.
</details>
```

The `<summary>` line labels the approach as legacy and records when it was deprecated. The body gives the old endpoint and says plainly that it is unsupported. Historical context is kept this way without cluttering the main content.